**Sending a request parameter that the Anthropic Java SDK has no method for**

*The builder doesn't expose a field I need to send to the Claude API. I assume a typed SDK locks me into what it knows about, so should I drop it and write my own HTTP calls?*

You can keep the SDK. Its types are designed around the documented API, but the Anthropic Java SDK also lets you work with parts of the API that are undocumented or that it doesn't support yet. Three methods set undocumented request parameters, one for each place in the request:

- `putAdditionalHeader` adds an HTTP header.
- `putAdditionalQueryParam` adds a query parameter.
- `putAdditionalBodyProperty` adds a property to the request body.

Pick the one that matches where the parameter belongs, and build the rest of the request with the usual typed methods.